**`/reload-plugins` and plugin MCP servers**

`/reload-plugins` has a limit in Claude Code sessions that lack an interactive terminal: it neither connects nor disconnects the Model Context Protocol (MCP) servers bundled in plugins. Those changes wait for the next session. The general rule for enabling or disabling a plugin mid-session is that Claude Code connects or disconnects the plugin's MCP servers at the moment the change applies.